**Choosing a thinking mode on recent Claude models**

For extended thinking on Opus 4.6+, Sonnet 4.6+, or the Fable and Mythos 5, 5.1 and 5.2 models, a Claude API request should not set a fixed thinking budget through `budget_tokens`. The recommended setting for this group is adaptive thinking. In the TypeScript SDK it is a property of the object passed to `client.messages.create`:

```typescript
thinking: { type: "adaptive" },
```